An equipment-rental agent built on Claude booked the wrong lens for a film crew in one test case, yet it scored well. The rental manager wants to read the whole conversation, including what the inventory tool returned.

The `report.html` produced by the build-eval workflow for Claude-powered apps gives access to that exchange, and it comes in two forms. The full viewer has a Transcripts tab. Clicking a case there shows the system prompt, every tool call and its result, and the model's response, alongside the grade and the judge's reasoning. The lite report instead links each per-case row to that case's trace file, where the exchange can be read. With the full viewer, the manager clicks into each case. With the lite report, the manager opens two or three trace files, starting with the lens booking.